The WorkOS SSO setup flow for connecting Ping Identity to Claude starts at a different address depending on the type of organization. Claude Team and Enterprise plans use claude.ai/admin-settings/identity, while Console organizations use platform.claude.com/settings/identity. Once the flow is started, it should stay open alongside the Ping admin console while the admin works through the single sign-on steps.